**MCP authorization as the way to identify a user during elicitation**

MCP authorization is what a Model Context Protocol (MCP) server should rely on to identify the user when it uses elicitation, the feature for requesting information from users through the client. The 2026-07-28 MCP specification gives a non-normative pair of examples. Relying on authorization to identify the user is the correct approach. Treating user input like "I am joe@example.com" as authoritative is the incorrect one.